**Q: I inherited an MCP tunnel in claude.ai from a colleague who left. How can I tell whether it's one of the early preview ones before I add another host to it?**

Open the tunnel's page in claude.ai and look for three signs. A research preview tunnel shows a **Beta** badge, or shows **Beta token**, or has no **Connect tokens** section. Any one of those identifies it.

If you see one, read the "Upgrading from research preview" guidance first, before you serve the tunnel from several clusters or hosts in Claude Enterprise. The missing section is worth noticing because an added Docker Compose host needs a connect token of its own, named for that host and obtained from an Owner or Primary Owner.